A debugging screen inside a pet-adoption matching app shows the text of any failed Claude API response. To display the identifier of the failed call as well, the developer had threaded response headers through three layers of code, and the plumbing broke whenever someone refactored it.

A change on August 19, 2025 made that plumbing optional. From that date, the Claude API included request IDs directly in error response bodies, alongside the existing `request-id` header. The request ID, which identifies the individual request, was therefore available in two places when an error occurred: the body of the error and the header. The developer could read it from the body that the debugging screen already received. Code elsewhere in the app that read `request-id` still had the header to read. Claude Platform's "Error shapes" guidance covers the error format.